**Q: We run Claude in a couple of places and on several models. Before I plan around the automatic retry after refusals, which models and platforms actually have it?**

The feature is called server-side fallback, and it is in beta on two platforms: the Claude API and Claude Models on Google Cloud (Anthropic managed). Requests need the `server-side-fallback-2026-07-01` beta.

Ten models support it:

- `claude-fable-5-2`
- `claude-mythos-5-2`
- `claude-fable-5-1`
- `claude-mythos-5-1`
- `claude-fable-5`
- `claude-opus-5-6`
- `claude-opus-5-5`
- `claude-opus-5`
- `claude-sonnet-5-6`
- `claude-sonnet-5-5`

For a model or platform outside these lists, use client-side fallback, in which the SDK performs the retry.